A tutoring app might want replies that feel friendly and that recognize how the student put the question before getting to the answer. Claude Opus 4.8 tends to be more direct than that by default, so the app's prompt should request the warmer voice. Anthropic's example does it with two instructions in one line: adopt a "warm, collaborative tone", and acknowledge the user's framing before answering. Add it whenever the product voice is warmer or more conversational than the model's direct style.